**Worked example: a seat review with Claude's analytics chat**

An admin at an organization on Claude's Enterprise plan wants to show a finance lead how seats are being used. The finance lead has no access to the analytics dashboard. The admin opens analytics chat, the feature that answers plain-language questions about the organization's usage, and works through one conversation.

**"What's our seat utilization rate?"** The result appears inline with a summary below it. In analytics chat, Claude's summary calls out the direction and magnitude of change, but Claude won't judge whether a number is good or bad for the organization.

**"Now compare that to last month."** A comparison with a prior period gives the admin a reference point. Because analytics chat keeps context within the conversation, the admin does not restate the metric.

**"Which seats haven't been used in 30 days?"** This query lists individual users, so it returns up to 20 at a time. The same cap applies to top spenders and least active users. If 20 entries come back, the admin should not read that as the total number of inactive seats.

**"How many pending invites do we have?"** Pending invites are another supported seats-and-users question.

**"Show me spend by group."** The admin pivots to groups and teams, then asks "Where are we getting the most value per seat?" and "Which teams doubled their Claude usage this month?"

To share a finding, the admin hovers over the chart and clicks to download it. The exported file can go to the finance lead, since stakeholders without dashboard access can receive it.